**`mrtr_empty` and `mrtr_loop` in the MCP Inspector's MRTR showcase**

`mrtr_empty` and `mrtr_loop` are served by `test-servers/configs/mrtr-showcase-http.json`, the MCP Inspector's modern-era (2026-07-28) test server for multi-round tool results (MRTR), where a tool returns `input_required` and the client retries `tools/call`. `mrtr_empty` runs one elicitation round and then completes with an empty result, holding neither `content` nor `structuredContent`. `mrtr_loop` never completes, so the client stops when it reaches its `MRTR_MAX_ROUNDS` limit.